**Using a custom PIN with the Zoom Cobrowse SDK**

In a Zoom Cobrowse SDK session, a PIN is what an agent uses to join. For developers who want a custom PIN, the config object passed to `new ZoomCobrowse(config)` has one option that switches the behavior on and another that carries the value. The value is typed as a string and the switch as a boolean. The Zoom plugin's Cobrowse SDK API reference, in Anthropic's `knowledge-work-plugins` repository, calls the switch `byop.enabled` and the value `byop.pin`.